Overnight, a job translates thousands of museum exhibit captions through the Claude API. When it gets told to slow down, it pauses for a number of seconds that the developer picked at random.

The Anthropic Python SDK offers a better figure. A rate-limited call raises `anthropic.RateLimitError`, and the exception exposes the HTTP response as `e.response`. That response's `retry-after` header gives the wait in seconds:

```python
import anthropic

try:
    response = client.messages.create(...)
except anthropic.RateLimitError as e:
    retry_after = int(e.response.headers.get("retry-after", "60"))
    print(f"Rate limited. Retry after {retry_after}s.")
```

The second argument to `.get()` supplies `"60"` as a fallback when the header is absent, and `int()` turns the string into a number. The caption job can pause for `retry_after` seconds and then send the next request.